Cloud Audit Logs is not a complete history of the Claude Console's Data retention page for Claude Models on Google Cloud (Anthropic managed). It has no record of changes to storage destinations, to the policy for new workspaces, or to a workspace's storage, key, or Anthropic Human Review setting. The gap is relevant when setting up the beta Enterprise Frontier Safeguards, because the bucket and key are added on that page.